**`tool_removal` for a tool with an async call (Claude Messages API, beta)**

A `tool_removal` block withdraws a custom tool so that Claude stops calling it. It belongs to mid-conversation tool changes, which are in beta. After an async call, one first answered as `running`, the tool's definition must remain in later requests, so keep the definition and use the block. On a model without mid-conversation tool changes, answer further calls with a `failed` result that says the tool is no longer available.